A product manager's work runs from writing feature specs and managing roadmaps to communicating with stakeholders, synthesizing user research, analyzing competitors, and tracking product metrics. One plugin in the Claude marketplace on claude.com is described as covering all six of these activities, which its listing calls "the full PM workflow," where PM stands for product management. The plugin's name is Product Management.